# Questions and answers: measuring Cowork activity for specific groups

**Which Claude API endpoint reports how many people use Cowork each day?**
Get Activity Summaries, at `GET /v1/organizations/analytics/summaries`, returns organization-wide summaries for a date range, covering active users, seats, invites and adoption rates.

**Can any organization call it?**
No. It is available to organizations on a Claude Enterprise plan, and the API key must carry the `read:analytics` scope.

**Where are the Cowork numbers?**
Each daily entry has three of them. `cowork_daily_active_user_count` is the number of users with Cowork activity on that day, `cowork_weekly_active_user_count` covers the 7-day rolling window, and `cowork_monthly_active_user_count` covers the 30-day rolling window.

**How do I restrict the series to two RBAC (role-based access control) groups?**
Repeat the filter parameter. The entries are combined with OR, and a request can hold up to 100 of them:

```http
GET /v1/organizations/analytics/summaries?starting_date=2026-03-01&filter[]=rbac_group_id:{id}&filter[]=rbac_group_id:{id}
```

Replace each `{id}` with a different group's identifier.

**Which identifier format works?**
Either a bare group UUID or the tagged id beginning `rbac_group_`, the form emitted in responses and by the spend-limits API.

**Can I filter by something else, such as a product?**
The only dimension that `filter[]` supports is `rbac_group_id`.

**Does the filter apply today's membership to past days?**
It uses time-of-usage attribution instead. For each UTC day it matches the users who held the group at any point during that day, and the entire day series is re-aggregated from member-level activity. On those scoped rows, the org-wide seat and invite fields and the adoption rates derived from them are null.